Suppose the fingerprints printed from a Claude Enterprise MCP tunnel's installs don't match one certificate authority (CA) on the tunnel's page, and no one recognizes it. It could be an older CA that some install continues to serve, so that possibility is checked first, while working with an Owner on revoking the unused certificate. When the CA still has no explanation afterward, revocation isn't sufficient, and the case calls for the compromised MCP tunnel response.